Every external call in the next 7 days gets a company snapshot, attendee profiles, signals and recommended objectives in the briefing written by `weekly-prep-brief`, a skill of the Common Room plugin for Claude. A single call is handled by `call-prep`, which gives priority to Gong/call recording activity and delivers a company snapshot, a profile of each attendee, signal highlights, tailored talking points, likely objections and a recommended outcome. Once the call is over, `call-prep` uses the transcript or the user's notes to log activities, an account note and role tags.